`analyzeMeeting`, the usage example in the Zoom plugin's Reports pattern, fetches meeting metadata and then the participant report. A comment in it notes that code must wait for the meeting to end before getting reports, typically by polling or by waiting for the `meeting.ended` webhook. Once the list is retrieved, the function prints each participant's `name` and `duration`.

```javascript
const participants = await getParticipantsList(meetingId);

participants.forEach(p => {
  console.log(`- ${p.name}: ${p.duration} minutes`);
});
```